An architect must decide the order in which to translate files, and her codebase has files that import each other in loops. She wants to know whether a tool will catch those loops and ignore outside libraries.

Anthropic's Claude Code Migration Kit includes dependency-map scripts, and its run notes record checks on test fixtures in a sandbox on 2026-06-10. `depmap_python.py` was given a 3-file relative-import cycle plus stdlib and third-party imports; it detected the cycle as one batch, excluded externals, and gave byte-identical output across runs. `depmap_ts.mjs` handled an import/export-from/require cycle with bare specifiers and index resolution; it detected the cycle, excluded bare specifiers, and was deterministic. `depmap_c.py` was given a quoted-include header cycle plus angle includes; it detected the cycle (bar.h ⇄ foo.h) and excluded system headers.